An IT administrator holds a voucher for a proctored Claude exam and can't work out how to book a date. He searches Claude Academy, Anthropic's free course site, and prepares to message its support. Meanwhile a self-employed friend asks how she can sign up too.

Claude Academy is the wrong place for his question. Scheduling an exam, exam access, vouchers and credentials earned by exam all fall under the Claude certification program, where Pearson delivers the exams and Credly issues the credential. He should go through the partner training site, anthropic-partners.skilljar.com.

That program is only available to companies in Anthropic's partner program, so his friend can't join it from outside one. She can still earn free completion badges by passing course quizzes on academy.claude.com.